**Q: After I accept an elicitation, does the tool pick up where it stopped? I'm watching for a new tool-use event and nothing shows up.**

The call is made again, and you won't see that event. With Claude Managed Agents on Amazon Bedrock (beta), once a `user.mcp_elicitation_response` of type `accept` answers an MCP server's request for the person to act (an `agent.mcp_elicitation`), the service makes the MCP tool call a second time with the same input. It writes no second `agent.mcp_tool_use` event for that repeat.

The repeat carries a risk: if the first call already changed something before the MCP server asked, that change can happen twice. One exception applies. If the tool has been removed or disabled, or its `mcp_servers` entry has changed, the service skips the call and it ends with an error result.